Filling in a change request form, a systems administrator at a game studio reaches the field that asks which ports and protocols the new software uses. The software is Claude Desktop, and the answer is short: its traffic is HTTPS on port 443.

There are two kinds of exception to record. Voice call audio isn't covered by the HTTPS on port 443 statement. And the port can differ when the studio itself configures a custom port for OTLP, for an LLM gateway, or for an MCP (Model Context Protocol) server. If the studio runs, say, an MCP server on a nonstandard port, the administrator lists that port on the form as well. With no custom ports configured for those three, everything apart from voice call audio stays on 443.